A developer building an automated bug-fixing bot for a food delivery app starts each run with a message telling the agent to fetch the codebase itself. She wants the code already present when the agent takes its first step.

Claude Managed Agents (beta) handles this with a session resource, an item attached to a session when it is created. A resource of type `github_repository` clones the repository into the session container during initialization, before the agent begins execution. From there the agent can read and edit the files, and commit and push with `git` through its `bash` tool.

In TypeScript, add the entry to `resources`:

```ts
const session = await client.beta.sessions.create({
  agent: agent.id,
  environment_id: envId,
  resources: [{
    type: 'github_repository',
    url: 'https://github.com/owner/repo',
    authorization_token: process.env.GITHUB_TOKEN,
  }],
});
```

The fetch instruction can then come out of the prompt.